**When a plugin marketplace's latest sync attempt finished**

The finish time of the latest completed synchronization attempt is recorded whether that attempt succeeded or failed, so a recent timestamp is not evidence of success. A repository-backed marketplace that has never been synchronized still shows a time: the moment it was created. Marketplaces with no repository synchronization show null. In the Claude API's Plugins API (Claude Enterprise only), `GET /v1/organizations/plugin_marketplaces` returns this RFC 3339 value as `last_sync_ended_at`.